**Two claims that a federation rule matches: `sub` and `aud`**

When a SPIFFE workload authenticates to the Claude API through Workload Identity Federation, it presents a JWT-SVID, a signed JWT. The `match` block of the Anthropic federation rule tests two of its claims.

```json
{
  "subject_prefix": "spiffe://prod.example.com/ns/inference/sa/worker",
  "audience": "https://api.anthropic.com"
}
```

The `sub` claim is the workload's SPIFFE ID, a URI string that `subject_prefix` treats as opaque text. An exact ID, as above, is the narrowest match. A trailing `*`, as in `spiffe://prod.example.com/ns/inference/*`, admits the whole path and should be used only if all workloads registered there should map to the same Anthropic service account. A Common Expression Language (CEL) `condition` handles more complex patterns. Choose the most specific match that the workload allows.

The `aud` claim is requested when the token is fetched, and the rule's `audience` should repeat that value. With the spiffe-helper sidecar, it is the audience in the helper's configuration. With a token provider in the Anthropic Python SDK, it appears in code as a set of strings:

```python
import os
import anthropic
from spiffe import JwtSource

AUDIENCE = "https://api.anthropic.com"
jwt_source = JwtSource()  # agent socket at SPIFFE_ENDPOINT_SOCKET


def fetch_jwt_svid() -> str:
    svid = jwt_source.fetch_svid(audience={AUDIENCE})
    return svid.token


credentials = anthropic.WorkloadIdentityCredentials(
    identity_token_provider=fetch_jwt_svid,
    federation_rule_id=os.environ["ANTHROPIC_FEDERATION_RULE_ID"],
    organization_id=os.environ["ANTHROPIC_ORGANIZATION_ID"],
    service_account_id=os.environ["ANTHROPIC_SERVICE_ACCOUNT_ID"],
    workspace_id=os.environ.get("ANTHROPIC_WORKSPACE_ID"),
)
client = anthropic.Anthropic(credentials=credentials)
```

The function itself is passed as `identity_token_provider`. The SDK runs it before each exchange and therefore presents an unexpired SVID.